**Q: What's the `outc_` ID on a define-outcome event, and why would its timestamp change? (Managed Agents, Bedrock)**

In the beta Managed Agents events API on Amazon Bedrock, a `user.define_outcome` event describes what the agent should produce and how to grade it. Its `outcome_id` is an ID beginning with `outc_` that the server generates. The `span.outcome_evaluation_*` events point back to it, and so does the session's `outcome_evaluations` list.

The `processed_at` field holds two meanings in sequence. While the outcome is waiting, it shows when the event arrived. After that, it shows when the server processed the event.

One warning applies: Amazon Bedrock has no support for outcomes. Although the event appears in the response schema of `GET /anthropic/v1/sessions/{session_id}/events`, a request that sends `user.define_outcome` is rejected with a 400 error.